Say a Ruby service deploys to staging and production, each with its own workspace on Claude Models on Google Cloud (Anthropic managed). Setting the `ANTHROPIC_GOOGLE_CLOUD_WORKSPACE_ID` environment variable in each environment supplies the workspace ID without a constructor argument. A service that prefers explicit configuration passes `workspace_id:` at construction instead. Both routes need the `googleauth` gem plus the main `anthropic` gem, which contains the class being configured: the Anthropic Ruby SDK's beta `Anthropic::GoogleCloudClient`.